The Verification Portal can ask your company to confirm several program requirements before you accept the terms for Enterprise Frontier Safeguards (in beta on Claude Platform). You respond to Anthropic's alerts within 48 hours, report back within 7 days, and use phishing-resistant multi-factor authentication. For **Internal use**, you separate traffic with workspaces within 2 weeks. For **Customer use**, you separate traffic with user profiles before you serve customers.